**Verification Portal applications for Claude Opus 5.6**

The Verification Portal is where an organization without an Anthropic account team applies to use Claude Opus 5.6 under its legacy zero data retention (Legacy ZDR) arrangement. Organizations that already qualify for Enterprise Frontier Safeguards are exempt from applying. Approval is not guaranteed, as some applicants are not approved. For an organization that has to apply, the existing arrangement covers Claude Opus 5.6 only after Anthropic approves the application.